Anthropic's webinar "Building your first workflow with Cowork" is described as ideal for brand new users. It offers an overview of three things: what Cowork is, how to get started with it, and how to get the most value out of it as what Anthropic calls the user's "agentic partner." The session is run by Anthropic's Customer Success Team.